Kwame is adding a marker to his recipe app's Claude API requests so that a long cooking handbook isn't processed at full price every time. A teammate told him that there is only one kind of cache, so his draft leaves the marker's contents empty, on the theory that there is nothing to choose.

He needs to fill it in. The feature is prompt caching, and its marker is the `cache_control` field, placed on the last block to be cached. The API caches everything from the start of the request through that block. The `type` field inside the marker is required, even though `ephemeral` is the only cache type. In his Python code, where `HANDBOOK` holds the handbook's text, the marked block looks like this:

```python
{
    "type": "text",
    "text": HANDBOOK,
    "cache_control": {"type": "ephemeral"},
}
```